Answering a tool call on the Claude Messages API with `status: "running"` in the `tool_result` block of the very next `user` message leaves the call open. It's treated as running up to the point when `messages` contains a final result for it, that is, a `tool_result` block that isn't marked as running. A call that starts out this way is termed an async call, and it belongs to async tools, which select models such as Claude Opus 5.5 support.